# Decision Guide: Is This a Job for `client-letter`?

The legal-clinic plugin ("Claude for Law School Clinics") in Anthropic's anthropics/claude-for-legal repository includes a skill named `client-letter`. It exists so clinic students don't retype the same routine letter every week, and it works from templates for appointment confirmations, document requests and brief "we filed it" updates. The questions below sort a message into or out of its scope.

**Does the message give substantive advice?** Then it is outside the skill, which handles routine correspondence only. Use the `/status client` command or talk with the professor.

**Does it deliver bad news or discuss case strategy?** Neither belongs in a template letter. The skill sends both to `/status client` or to a conversation.

**Is it confirming a meeting?** Choose the appointment confirmation. That template states the date, the time, the place or phone number, the student the client will meet and the documents to bring. It also asks the client to call the clinic at least 24 hours before if they need to reschedule.

**Is it asking the client for papers?** Choose the document request. That template lists what is needed and says how to get it to the clinic, whether by drop-off, by email or at the next appointment. It sets a send-by date and explains the reason when there is a deadline. Clients who are missing documents, or who aren't sure what the letter means, are invited to call.

**Is it a short note that something was filed?** The brief update type covers it.

As an example, a letter telling a tenant to bring a lease fits the skill, while a letter discussing how the clinic plans to argue the tenant's case does not.